The parameter `updated_at[gte]` carries a polling job's position from one run to the next in the Safety Cases API, a beta part of Anthropic's Compliance API. A Safety Case is a case that Anthropic sends your organization about flagged messages. Omit the parameter on the first run. After each run, save the largest `updated_at` value that the job read, and pass it as `updated_at[gte]` the next time. The response then holds the Safety Cases that opened, closed, or got a Safety Notice (a message from Anthropic) since that timestamp. Running the job regularly lets your team respond promptly.